**Checking an agent's versions on Amazon Bedrock from the command line**

From a terminal, a developer with an agent ID, an AWS Region and AWS credentials in environment variables can fetch the versions of a Managed Agents (beta) agent with one command:

```bash
curl https://bedrock.$AWS_REGION.amazonaws.com/anthropic/v1/agents/$AGENT_ID/versions \
    -H 'anthropic-version: 2026-10-21' \
    -H 'anthropic-beta: managed-agents-2026-04-01' \
    --aws-sigv4 "aws:amz:$AWS_REGION:bedrock" \
    --user "$AWS_ACCESS_KEY_ID:$AWS_SECRET_ACCESS_KEY" \
    -H "x-amz-security-token: $AWS_SESSION_TOKEN"
```

No query parameters are set here, so the default limit of 20 results per page applies. The command calls the Claude API endpoint named List Agent Versions (Amazon Bedrock).